**Will the Claude API reject a duplicate RBAC group name?**

My script renames groups, and I was counting on the API to stop me if another group is already called "Engineering".

**Answer:** Don't count on that. An RBAC Group's `name` is not uniqueness-enforced, so Update RBAC Group (`POST /v1/organizations/rbac_groups/{rbac_group_id}`) doesn't require the new name to be different from the names other groups have. If you want distinct names, your script has to check for duplicates itself. The constraint that does apply to a `name` string is length, from 1 to 255.

This API is available only to Claude Enterprise organizations, and groups provisioned by an identity provider (source type `"scim"`) can't be renamed through it.